A bakery chain's ordering assistant is gaining a catering version with its own workspace on Claude Platform on AWS. The developer wants the existing key to encrypt and decrypt for retail and catering, and for none of the account's other workspaces. His draft overwrites the retail value in the policy with the catering one.

With a customer-managed encryption key (CMEK), that choice lives in a `StringEquals` condition that lists compartment IDs, the value that Get Workspace returns as `compartment_id`. Retail already has the key, so it stays listed and catering is added beside it:

```json
"StringEquals": {
  "kms:EncryptionContext:anthropic:compartment_uuid": [
    "<RETAIL_COMPARTMENT_UUID>",
    "<CATERING_COMPARTMENT_UUID>"
  ]
}
```

The entry belongs in the `AllowClaudePlatformOnAWSCrypto` statement, next to the `ArnLike` entry on `aws:SourceArn`. Removing `StringEquals` while keeping `ArnLike` would have a far wider effect, opening the key to every workspace in the AWS account.